**Why do a few of our machines open a chat when everyone else gets a task?**

*I manage Claude Desktop on 3P for my company. Unified Claude is on, yet some home screen messages still start plain chats. I thought every message became a task.*

Check the app version on those devices. With Unified Claude, a home screen message normally starts a task, a conversation in which Claude has more tools than in a chat. Earlier versions of Claude Desktop on third-party platforms (3P) start a chat instead in two cases:

* **Before version 20.3155.0**: the app finds that Claude's virtual machine can't run on the device.
* **Before version 20.10192.0**: the device runs Windows with the legacy `.exe` install.

On current versions, a device without the virtual machine gets tasks without shell commands.